**How do I get an admin token in my terminal?**

*Need to call the Claude Admin API's Workload Identity Federation endpoints by hand. Commands?*

Those endpoints need an OAuth token with the `org:admin` scope. Install the latest version of the `ant` CLI and run:

```bash
ant profile list
unset ANTHROPIC_API_KEY
ant auth login --profile admin --admin
export ANTHROPIC_AUTH_TOKEN=$(ant auth print-credentials \
  --profile admin --access-token)
```

The first command marks your active profile with an asterisk. Note it so that you can switch back later. The `unset` line is necessary because the SDK and the CLI use `ANTHROPIC_API_KEY` instead of the token for as long as that variable is set. The last two commands sign in under a separate `admin` profile and export the token. Make your requests from this same shell.